Rendering and removing other people's video in a Zoom Video SDK for Web app depends on knowing when a remote participant turns video on or off, and which participant it is. One event supplies both pieces: `action` says `'Start'` or `'Stop'`, and `userId` identifies the person. The Zoom plugin's events reference flags it "Critical" for this job. Its name is `peer-video-state-change`.

```typescript
client.on('peer-video-state-change', (payload: {
  action: 'Start' | 'Stop';
  userId: number;
}) => {});
```